Walking back through an organization's older activities in Anthropic's Compliance API follows three steps. First, load a previously saved cursor, or leave `after_id` out of the request to begin at the start. Second, keep sending each response's `last_id` as `after_id` until a response reports `has_more` as `false`. Third, save the final `last_id`, but not before all the pages it covers are in storage. Together these steps form the backfill loop for the Activity Feed at `/v1/compliance/activities`.